**Getting long answers out more quickly**

Sofia is building a live coding-interview practice tool. Claude's worked solutions are long, and candidates sit waiting while the text is produced. She has been shortening the answers just to cut the wait.

The `speed` parameter of the beta Messages API sets the inference speed mode for a request. It takes `"standard"` or `"fast"`, and `"fast"` enables high output-tokens-per-second inference, which addresses the rate at which her long answers are generated.

```json
{"speed": "fast"}
```

Some models require the `fast-mode-2026-02-01` beta header when `speed` is `"fast"`. Sofia should check whether her model is one of them and, if so, send the header with the request:

```
anthropic-beta: fast-mode-2026-02-01
```

Requests where speed matters less can send `"speed": "standard"`.